A teacher unboxes a new Windows 11 laptop for her electronics club and discovers that Python is already on it, though she never installed it. She asks whether that copy is good enough for provisioning M5Stack devices or whether she should get another.

The m5-onboard skill, shipped in the cwc-makers plugin, notes that newer Windows 11 machines may come with Python pre-installed through the Microsoft Store. That version works, but it has quirky PATH behavior. It lives under `%LOCALAPPDATA%\Packages\PythonSoftwareFoundation.Python.*\`, and the skill's `detect.py` script checks that location too.

So the existing copy is usable. If she has the choice, the skill considers the version installed with the winget package manager more predictable:

```
winget install Python.Python.3.13
```